The bookkeeper for a small staking business is worried that asking an assistant for suggestions will quietly change how his ledger is summarized before he has looked at anything.

In the TRES Finance plugin for Claude Code, the tres-rollup-rules skill puts a review stage, Step 4 (User Review), between proposing rollup rules and creating them. Rollup rules merge many repetitive sub-transactions into one daily or monthly entry. After the HTML report and the numbered proposal table are presented, the skill tells Claude to offer four options:

- **Approve all**, which creates every proposed rule
- **Approve specific rules**, chosen by their numbers
- **Provide feedback**, after which Claude re-analyzes
- **Cancel**, so that no rules are created

Claude is instructed to wait for his response before proceeding. The skill states the condition directly: "Never create a rule without explicit confirmation."